**Q: I'm new to trials. If someone is randomized to the drug arm but ends up getting the control, does the clinical-trial-protocol skill still count them in the drug arm for the main efficacy result? I assumed it does.**

Yes, when the analysis uses the Intent-to-Treat (ITT) population. The clinical-trial-protocol skill in Anthropic's anthropics/healthcare repository defines ITT as all randomized participants, analyzed according to their treatment assignment as randomized, regardless of the treatment they actually received. Everyone who undergoes randomization is included, and there are no exclusions. The skill makes ITT the primary population for efficacy analyses, describing it as a conservative approach that preserves randomization.